# How to Register Two Tools for a Library Catalog Assistant in Go

This recipe uses the Anthropic Go SDK, which needs Go 1.25+, to describe two functions to the Claude API: one that finds a book and one that reports a branch's hours. A tool definition consists of a name, a description and a schema for its input.

**1. Declare an input struct per tool.** The `json` tag names the property and `jsonschema_description` explains it.

```go
type FindBookInput struct {
	Title string `json:"title" jsonschema_description:"The book title to search for."`
}

type BranchHoursInput struct {
	Branch string `json:"branch" jsonschema_description:"The library branch name."`
}
```

**2. Write one generic schema helper** with `github.com/invopop/jsonschema`. It reflects a zero value of `T` and copies two parts of the result.

```go
func GenerateSchema[T any]() anthropic.ToolInputSchemaParam {
	reflector := jsonschema.Reflector{
		AllowAdditionalProperties: false,
		DoNotReference:            true,
	}
	var v T
	schema := reflector.Reflect(v)
	return anthropic.ToolInputSchemaParam{
		Properties: schema.Properties,
		Required:   schema.Required,
	}
}
```

**3. Fill in the `anthropic.ToolParam` values.** `Name` is an ordinary string, while `Description` goes through `anthropic.String`.

```go
toolParams := []anthropic.ToolParam{
	{
		Name:        "find_book",
		Description: anthropic.String("Searches the catalog by title."),
		InputSchema: GenerateSchema[FindBookInput](),
	},
	{
		Name:        "branch_hours",
		Description: anthropic.String("Returns opening hours for a branch."),
		InputSchema: GenerateSchema[BranchHoursInput](),
	},
}
```

**4. Wrap each one by pointer.** The request's `Tools` field has the type `[]anthropic.ToolUnionParam`, so every definition is placed in `OfTool`.

```go
tools := make([]anthropic.ToolUnionParam, len(toolParams))
for i, toolParam := range toolParams {
	tools[i] = anthropic.ToolUnionParam{OfTool: &toolParam}
}
```

**5. Attach the slice to the request,** where `messages` is a `[]anthropic.MessageParam`.

```go
message, err := client.Messages.New(context.TODO(), anthropic.MessageNewParams{
	Model:     anthropic.ModelClaudeOpus5_6,
	MaxTokens: 1024,
	Messages:  messages,
	Tools:     tools,
})
```